A developer building a Model Context Protocol (MCP) client for a design studio's file browser wrote a helper that escapes every URL and tool name before placing it in a header, just to be safe. She wants to know whether the helper is needed.

For the cases in the conformance tests of SEP-2243 (created 2026-02-04, Final), it is not. That proposal has Streamable HTTP clients mirror `params.name` or `params.uri` into the `Mcp-Name` header. These values are sent as-is, and the server accepts them:

```
Mcp-Name: my-tool-name
Mcp-Name: my_tool_name
Mcp-Name: file:///path/to/file%20name.txt
Mcp-Name: https://example.com/resource?id=123
```

Hyphens, underscores, special characters such as `%20`, and query strings all pass through unchanged. Leaving them alone also matters because servers reject headers that differ from the body. SEP-2243 is kept as a historical record; the current MCP specification is the authority on later changes.